Regulatory paperwork after the lab includes standard operating procedures (SOPs), deviation write-ups, inspection-readiness summaries, medical information responses, and serious adverse event (SAE) narratives with their quality control. It extends to Common Technical Document (CTD) modules and gap analysis against current guidance, clinical study report (CSR) sections drafted from tables, listings and figures (TLFs), and protocols and synopses drafted against the sponsor shell. Provided that qualified human review happens before anything enters a regulated record, Anthropic's Claude Science product guide lists these drafting and checking tasks as use cases for Cowork and Microsoft 365.